A scheduled task in Claude Cowork runs a job on a recurring basis. Users create one by asking Claude to set it up or by opening Scheduled in the sidebar. This example prompt automates retro prep with the Engineering plugin's `/tech-debt` and `/standup` skills:

```
Set up a scheduled task for every Friday at 3pm: run /tech-debt on the cycle that just closed and /standup on the last two weeks, write both to Platform/retros/<sprint>/, and post the handoff to #oncall-platform.
```

The task drafts the sprint retro and the on-call handoff, files them and posts the handoff.